**Q: Code debt in the Engineering plugin's tech-debt skill: what counts, and what's the risk?**

Three examples are listed for code debt: duplicated logic, poor abstractions and magic numbers, meaning unexplained literal values written directly into the code. The risk that the skill attaches to this category has two parts, bugs and slow development. Code debt is the first of six categories in the tech-debt skill, which ships in the Engineering plugin from Anthropic's anthropics/knowledge-work-plugins repository. The other five categories cover architecture, tests, dependencies, documentation and infrastructure, so a problem such as an outdated library or a flaky test is filed under a different heading than code debt.